**Finding the rate and channel count of Zoom raw audio**

An application that needs to know whether raw audio from the Zoom Video SDK for Windows is mono or stereo, and at what rate it was sampled, can ask the `AudioRawData` object that arrives with each raw audio callback. A channel value of 1 stands for mono and 2 for stereo, and the method that supplies it is `GetChannelNum()`. The rate is usually 32000 and comes from `GetSampleRate()`. Both results have the type `unsigned int`.

```cpp
unsigned int sampleRate = data->GetSampleRate();
unsigned int channels = data->GetChannelNum();

std::cout << "Audio format: " << sampleRate << " Hz, " 
          << channels << " channel(s)" << std::endl;
```